Reading only the last event of a Claude Messages API stream will usually miss the thinking-block drop report. The final `message_delta` includes it solely when a server-side model fallback occurred partway through the stream. In every streamed response from a thinking-capable model under the beta header `thinking-binding-controls-2026-08-01`, the place to read `input_transformations` is the beginning: the `message` object inside the `message_start` event. Handle the second copy as well if your requests can fall back to another model mid-stream.